The Primary Owner of a nursing home group's Claude Enterprise organization enabled HIPAA last month. Staff still open Claude Code and Claude Cowork without trouble, so he assumes both fall under Anthropic's Business Associate Agreement (BAA).

Enabling HIPAA and applying the HIPAA configuration to Claude Code (local mode) and Cowork (local mode) are separate steps, and he has done only the first. In that state, members can use either product where an Owner has it turned on, but access does not mean coverage. The BAA covers Claude Code in the terminal and in the Code tab of Claude Desktop only with zero data retention (ZDR) for Claude Code, which is available for qualified accounts only. Claude Code without that ZDR is not covered, and neither is Cowork. To bring both local modes under the BAA, he must apply the HIPAA configuration to both products.